Three services make up a parking-garage payment platform: a TypeScript customer portal, a C# back office, and a Go gate controller. The lead developer is scripting one setup file so that each can call Claude through the company's Azure account, and he needs the right package per language.

Anthropic's client SDKs support Claude in Microsoft Foundry through a platform-specific package or client class, depending on the language. All three of his languages install a Foundry-specific package:

```bash
# TypeScript
npm install @anthropic-ai/foundry-sdk

# C#
dotnet add package Anthropic.Foundry

# Go
go get github.com/anthropics/anthropic-sdk-go/v2/foundry
```

The Go path includes `/v2` before `/foundry`. If the TypeScript or Go service authenticates with Microsoft Entra ID, it also needs the Azure Identity library for that language.